When a web app needs a Zoom meeting embedded inside its own interface, and its developer wants Promise-based APIs along with more control over layout, the partner-built Zoom plugin in Anthropic's knowledge-work-plugins repository points to Component View. Those are the criteria listed under "When To Use" in the plugin's Component View (React) example for the Zoom Meeting SDK for Web.